**A control with an accepted risk had been showing `passed` and no attestation in the Security posture endpoint of the Compliance API. Today it came back as `failed_check_accepted_risk`. Can I close my placeholder quietly?**

Close it, but flag it for review once. The earlier situation was row 9 of the daily check's decision table: your newest stored activity is `attested`, `changed`, or `renewed` with `accepted_risk`, while the response has a `null` `attestation` and a `status` of `passed`, `matches_profile`, or `exceeds_baseline`. Row 9 has you store a placeholder, a stand-in record keyed on the control. When that placeholder resolves because the attestation shows as `failed_check_accepted_risk`, the risk is in effect, and that is the reason for the single review.